**Q: Looking at Planday's Claude integration, it seems there are separate tools for absence, working-time rules and staff lookups rather than just shift tools. Is that accurate?**

Yes. Beyond its shift tools, the early-access Planday integration for Claude has a pair of tools for each of those three areas. Absence is covered by `list_absence_accounts` and `list_absence_policies`. Working-time rules are covered by `list_working_time_rules` and `get_working_time_rule`. Staff lookups use `list_employees` and `list_departments`. These correspond to three of the integration's core capability areas: Absence (live leave balances and policies), Compliance (working-time rules on a schedule) and Employees (staff groups, roles and department structures).